The technical director of an architecture firm sets one rule for the agent that organizes drawing sets: shell commands need a human yes, and everything else may be judged by the server. The developer would rather not spell out a policy for each tool.

In Claude Managed Agents, `default_config` applies to all tools in a toolset, and a `configs` entry overrides it for the one tool it names:

```json
{
  "type": "agent_toolset_20260401",
  "default_config": { "permission_policy": { "type": "auto" } },
  "configs": [
    { "name": "bash", "permission_policy": { "type": "always_ask" } },
    { "name": "web_fetch", "enabled": false },
    { "name": "web_search", "enabled": false }
  ]
}
```

Every `bash` call now waits for a `user.tool_confirmation` event. The file tools (`read`, `write`, `edit`, `glob`, `grep`) use `auto`, where the server runs, denies or pauses each call, and those judged safe run unreviewed. The two web tools are switched off.